Elsa is on call for an airline booking service. Her server logs use UTC on a 24-hour clock, her laptop is set to local time, and she keeps converting in her head whenever she compares a log line with a time shown in Claude Code.

Two Claude Code settings control the times in the interface. `timeFormat` shows them on a 12-hour or 24-hour clock, in UTC, or with a strftime pattern of her own. `timeZone` shows them in a time zone other than her system's.

To match the logs, Elsa can use the UTC option of `timeFormat`. If she later wants times as her teammates in another city see them, `timeZone` is the key for that. Both can go in any settings file: user, project, local or managed.